**`convert_tools`**

`convert_tools(tools)` turns a list of LangChain tools into a string with one `tool_name: tool_description` line per tool. It is defined in the Claude Cookbook's Python tutorial on building a RAG agent as a LangChain XML agent (March 14, 2024, langchain 0.1.11), where this conversion is a required step:

```python
def convert_tools(tools):
    return "\n".join([f"{tool.name}: {tool.description}" for tool in tools])
```

The returned string is inserted into the agent's prompt with `prompt.partial`:

```python
prompt.partial(tools=convert_tools(tools))
```